**Q: We set `allowedWorkspaceFolders`, so I believed Claude could never read outside those folders. Why did it use Read on a file elsewhere in a local Code session?**

There is an exception that may explain it. For third-party deployments, Claude Desktop v6.6395.0 (2026-11-17) changed how `allowedWorkspaceFolders` works in local Code sessions. Claude can use the Read tool on a long tool result that its own session saved, even though that saved file lies outside the listed folders.

The change is specific: it covers the Read tool, local Code sessions, and a long tool result saved by the same session. Check whether the file Claude read was one of those saved results.